Reading or changing a single service account in the Claude API means placing its ID at the end of the request path. The HTTP method then selects the operation. Retrieval uses `GET /v1/organizations/service_accounts/{service_account_id}`, named Get Service Account. Modification uses `POST` on that same path, named Update Service Account. Each call has to be authenticated with an `org:admin` OAuth access token, since these endpoints do not take an Admin API key.